`implicit` is a read-only Boolean attribute of the `anthropic_workspace_service_account` resource in the Anthropic Terraform provider (public beta). It is true when the membership is the implicit default-workspace membership, which every service account has when no explicit membership exists. Such implicit memberships carry the role `workspace_user`, and they cannot be removed.